Farah runs a small report-generation service in Python. Long answers from Claude sometimes come back unfinished, so she wrote a loop that checks why the response ended and fires off a "please continue" request by hand. The loop is fragile, and she wants one call to return the full answer.

The Anthropic Python SDK has a beta piece for this, `BetaAutoResumeMiddleware`. When a response stops at `max_tokens`, at the server timeout or at `pause_turn`, the middleware sends another request that picks up where the response stopped, so her single call returns the whole turn.

```py
from anthropic import Anthropic, BetaAutoResumeMiddleware

client = Anthropic(middleware=[BetaAutoResumeMiddleware(max_resumes=3)])
```

Before deleting her loop, she should check her requests. The Claude API cannot resume most requests that have a small `max_tokens`, `stop_sequences`, an output format or a strict tool.